Arjun's platform team pins its default models on Vertex. He finds that Claude Code's detection of effort and thinking support for the pinned Opus model doesn't match what he expects, and he also wants a friendlier label in the model picker.

Claude Code 2.1.84 added environment variables for both needs. The family `ANTHROPIC_DEFAULT_{OPUS,SONNET,HAIKU}_MODEL_SUPPORTS` overrides effort/thinking capability detection for pinned default models on third-party providers, namely Bedrock, Vertex and Foundry. The braces stand for three variables:

```
ANTHROPIC_DEFAULT_OPUS_MODEL_SUPPORTS
ANTHROPIC_DEFAULT_SONNET_MODEL_SUPPORTS
ANTHROPIC_DEFAULT_HAIKU_MODEL_SUPPORTS
```

The release also added `_MODEL_NAME` and `_DESCRIPTION` variants, which customize the label shown in the `/model` picker. Arjun uses the Opus `_MODEL_SUPPORTS` variable to override the detection and the name and description variants to change what his developers see.